A developer who defines their own tool for the Claude Messages API describes the `input` it accepts, which the model will then produce, with a JSON schema. That schema has `type: "object"`, optional `properties` and optional `required`, and it goes in `input_schema`.

```json
"input_schema": {
  "type": "object",
  "properties": {},
  "required": []
}
```

The model calls the tool by a `name` of letters, digits, underscores and hyphens, between 1 and 128 characters (pattern `^[a-zA-Z0-9_-]{1,128}$`), and `tool_use` blocks use the same name. These fields belong to the custom `Tool` object, whose `type` is optional and accepts `"custom"` or null.